**I have a big migration running in a second terminal and I'm tired of tabbing over to look at it. Can Claude Code just tell me when it's done?**

It can, as long as both sessions run on the same machine. Cross-session messaging, the Claude Code feature that lets one of your sessions pass text to another, includes an idle notice: Claude asks the other session to send back a single notice the next time that session goes idle or exits. A session counts as idle once it has finished a turn and has nothing queued. The feature is meant for waiting on long work elsewhere without checking on it. Both sessions need Claude Code v2.1.236 or later, so check the version in each terminal.